Is a report worth building when there is only one run to show? The developer of a Claude-based laundry-care advisor has measured the app as it stands today and has tried no alternative prompt. He assumes that the report exists only for comparisons and plans to read the saved conversations by hand.

The claude-api skill's `report.html` is useful at this stage. With only the `baseline` variant on disk, meaning the current version and no other, it renders as a pure eval viewer. The full viewer gives a per-case table with click-through transcripts. The lite report, produced when `build-report.mjs` is absent and `build-report-lite.mjs` runs instead, gives the per-case table with links to trace files. Either way he can find the case about a shrunken wool sweater, see its score, and open the conversation from `.claude/hillclimb/<flow>/report.html`.